A maintainer once had to hunt down a model name hard-coded in a dozen places when his team upgraded. Now he is adding a step where Claude writes a short description for each document chunk, and he wants the next upgrade to be a one-line edit.

The Claude Cookbook guide "Enhancing RAG with contextual retrieval" (published September 13, 2024) handles this in Python by defining the model name once, up front, so that switching is easier as new models are released. It then creates the Anthropic client that generates the contextual descriptions used for Contextual Embeddings, where context is added to a chunk before embedding:

```python
import os
import anthropic

MODEL_NAME = "claude-haiku-4-5"

client = anthropic.Anthropic(
    api_key=os.getenv("ANTHROPIC_API_KEY"),
)
```

Reading the key from `ANTHROPIC_API_KEY` is the default, so the `api_key` argument can be omitted.